**Our company is on Claude Enterprise, so I assumed we'd have everything the individual plans get. Can my team have Claude control desktop apps in Cowork?**

No, that assumption doesn't hold for this feature. Computer use, which lets Claude click, type, and open apps on your screen in Claude Cowork and Claude Code, is in beta and is limited to Pro, Max, and Ultra plans. Enterprise plans don't have access at this time, and neither do Team plans. It is easy to mix this up with the new Claude experience that combines chat and Cowork, which Team (in beta) and Enterprise plans can have where Chat and Cowork unified is turned on. Computer use has its own plan limit, and only those three plans qualify.